**Can Claude actually buy a shipping label through Shippo, or does it just look up prices?**

It can do both. The Shippo connector for Claude compares real-time rates across carriers such as USPS, UPS, FedEx, and DHL, and it also creates shipments and buys labels. A label can be refunded through the connector as well. Two more jobs surround the purchase: the connector validates and standardizes addresses, and it tracks packages. A seller could therefore check a recipient's address, compare live rates, buy the label, and follow the parcel, all through Claude and against the seller's Shippo account.